**Q: I keep seeing "watermark" and "C2PA" in talk about Claude. Same thing? Our integration code would have to handle it somehow, wouldn't it?**

They are two kinds of content marking, both described in the September 1, 2026 Claude Platform release notes.

The watermark applies to text: what Claude Fable 5.1 and Claude Mythos 5.1 generate carries Anthropic's text watermark. C2PA Content Credentials apply to files. Supported image, video, and audio files that Claude produces through the code execution tool carry them when you retrieve the files through the Files API on the Claude API.

Your integration can stay as it is. Marking requires no changes to your requests or to your response handling.